A data-analysis assistant lets users upload sales files, has Claude run code on them, and processes nightly jobs in batches. Its developer assumes that once the workspace has zero retention, every one of those pieces is included.

Coverage under Enterprise Frontier Safeguards (EFS), the beta Zero Data Retention offering for eligible organizations, is narrower than that. EFS covers requests to the Messages API in a workspace configured for EFS, whichever model handles them. Outside its scope is data that Claude Platform features store for their own use, and this holds even when the feature runs within a Messages API request.

For this assistant, the code execution containers, the Files API uploads and the Batch API results are all examples of uncovered data, as Claude Managed Agents sessions would be. The developer should list these separately from the Messages API requests that EFS covers.